**Q: How do I keep the idle sessions that Suspend session deletion has been holding in Claude Desktop on a third-party cloud?**

Start by raising all three retention periods to 3,650 days: `chatSessionRetentionDays`, `coworkSessionRetentionDays`, and `codeSessionRetentionDays`. Make the change in the configuration that sets them, and also in each per-group policy that sets any of them. This is the first of two steps in Anthropic's changelog entry of November 3, 2026; the second is to remove `sessionRetentionHold`, the key for Suspend session deletion, once devices have the new periods. Act before 12 pm PT on December 17, 2026. From then, version 4.16336.0 and later ignore the setting, your retention periods apply, and without the change the idle sessions it kept are deleted for good.